After a mortgage assistant finishes its slow `fetch_credit_summary` step, the developer drops that tool from later requests to keep them lean. The Claude Messages API rejects the next request with a 400 `invalid_request_error` containing `only when the call's tool is a custom tool that the request defines`. Deleting the tool's follow-up result changes nothing.

The step was an async call: its first `tool_result` had `status: "running"`, and a late result delivered the output afterward. A running result needs its tool defined as a custom tool for as long as the result is in `messages`. Removing only the late result leaves the running result in place, and it needs the definition too.

The fix is to put the `fetch_credit_summary` definition back and keep it in every later request, even though the call has ended. Stopping Claude from calling the tool again is done by withdrawing the tool, a separate mechanism.